Mariana coordinates events for a small nonprofit that pays for a Claude Team plan. She has heard that Anthropic merged two ways of working with Claude, and she wants to know whether that change has reached organizations on her kind of plan or is still limited to a preview.

It has reached them. Anthropic's changelog announced that Unified Claude is generally available on Team plans. Unified Claude is the name for an experience that brings chat and Claude Cowork together in one conversation, so the two no longer sit apart as separate starting points. For Mariana's organization, the feature becomes active when an admin turns on "Chat and Cowork unified" in Organization settings > Capabilities. The setting also turns on by default on December 1, 2026, unless an admin selects "Keep disabled" before then.